**Anatomy of the portfolio register in the ip-legal plugin**

The IP Counsel plugin (`ip-legal`) in Anthropic's claude-for-legal GitHub repository includes a skill, `/ip-legal:portfolio`, that tracks registrations, renewals, maintenance fees and use declarations. Its working record, called the register, is a YAML file at `~/.claude/plugins/config/claude-for-legal/ip-legal/portfolio.yaml`. The file opens with comment lines that include this warning:

```yaml
# Disclaimer: computed deadlines are reference only — confirm with USPTO/WIPO/
# relevant registry or the IP management system of record before acting.
```

Three top-level blocks follow. The `metadata` block names the company, records when the file was generated, last updated and last audited, and states the `source_system`, which may be Anaqua, CPA Global, manual or none. The `custom_rules` block holds manually captured rules for jurisdictions that the skill does not have built in. The `assets` block lists the portfolio itself.

An asset's `type` is one of five values: trademark, patent, copyright, design or domain. The template's trademark entry gives the `status` options as pending, registered, lapsed, abandoned and cancelled. Entries also carry the jurisdiction, the mark or title, the record owner, application and registration numbers, key dates, a `docket_id` (the asset's ID in the IP management system), `outside_counsel`, `business_owner` and free-text notes.

Inside each asset sits `next_deadlines`, a list that is computed and then refreshed whenever the skill runs with `--report` or `--audit`. Every item in it has six fields: `type`, `due_date`, `grace_end`, `basis`, `action` and `status`.